**Per-model documents and lineup-wide documents on Claude Platform**

Anthropic's references for a Claude model come in two scopes. Some describe one model version, and others cover every Claude model. The addresses linked for Claude Opus 5.5 (Claude API model ID `claude-opus-5-5`) show the difference.

The system card is a per-model document. It contains the safety evaluations for Claude Opus 5.5 and the deployment decisions made for it. A reader finds it on Anthropic's main site, at https://www.anthropic.com/claude-opus-5-5-system-card, and the version appears in the address.

The published system prompt is also specific to one model. It is the prompt that Claude Opus 5.5 uses on claude.ai and the Claude apps. Unlike the system card, it is part of the Claude Platform docs, where it sits under the release notes at https://platform.claude.com/docs/en/release-notes/system-prompts/claude-opus-5-5. Someone looking for both documents therefore visits two domains: www.anthropic.com for the card and platform.claude.com for the prompt.

The Model deprecations page has the wider scope. Its address, https://platform.claude.com/docs/en/about-claude/model-deprecations, names no model, and it lists lifecycle status and retirement commitments for all Claude models. A team that runs Claude Opus 5.5 beside Claude Sonnet 5.6 checks both in that one place.

The distinction matters during a migration. Claude Opus 5.5 is a legacy model with the status Active (legacy), and Anthropic suggests considering a move to Claude Opus 5.6, the current Opus model. After such a move, a bookmark to the deprecations page still serves the team. The two per-model links above continue to describe Claude Opus 5.5.